One message, with three jobs in sequence, is what a teacher should see at the end of each turn in which lesson documents are delivered. The printable-equipment offer comes first if it applies, the question about satisfaction with each document comes second, and 3–4 specific ways to iterate on the lesson come last. Anthropic's `k12-lesson-plan-creation` skill requires "EXACTLY ONE closing message" of this shape in Step 5c, on every output turn.